Prompt caching, compaction and context editing each behave in a defined way with `fallbacks`, the field for the Claude API's server-side fallback beta. A prompt cache belongs to one model, so the fallback model doesn't read the cache of the first model. Compaction and context editing carry over to the fallback model. One exception applies there: a declined summary doesn't fall back.